**When does my teardown script actually get called?**

Marek, a freelance web developer, has Claude Code build each isolated working copy through his own `WorktreeCreate` hook. His teardown script ran once without any question on screen, and he wants to know what sets it off.

The script belongs to the `WorktreeRemove` hook event, which covers worktrees that a `WorktreeCreate` hook created. In interactive use it fires in three cases:

- He exits a worktree session and chooses to remove the worktree when Claude Code prompts him.
- He exits a worktree session that he hasn't named, and Claude Code finds no changed or untracked files, so it removes the worktree without prompting.
- He asks Claude during a session to exit and remove the worktree, and Claude does so with the `ExitWorktree` tool.

Deleting a background session that runs in the worktree also fires it. The second case explains his silent run.